**Decision guide: how will your team receive Safety Cases under EFS?**

A workspace on Enterprise Frontier Safeguards (EFS, beta, Claude Platform) never has Anthropic Human Review on. The Safety Cases that Anthropic sends are your organization's to review, which raises two questions: who reads them, and how they arrive. Settle the first by assigning reviewers. The second depends on the workspace's two storage settings in the Claude Console.

| Setting | What it receives | Readable by your team? | Required? |
| --- | --- | --- | --- |
| **Sealed Safety Data storage** | Prompts, responses and model reasoning, encrypted in Anthropic's format | No, even in your own bucket | Yes, to create an EFS workspace |
| **Safety Case and Transcript storage** | Transcripts and Safety Cases | Yes | No |

**If you want readable material in your bucket,** select the bucket under **Safety Case and Transcript storage**. You can do so during setup or come back to it later.

**If you leave that setting at Not copied to your storage,** check whether your organization has access to the Safety Cases API. That API is then the only way Safety Cases reach your team.

**If you plan to select a bucket only for Sealed Safety Data,** don't count on it as review material. Owning the bucket doesn't let your reviewers open what is sealed.

**In every case,** verify that the Compliance API is on before the first request and leave it on. A request sent while it is off produces no Transcript, and your team can't go back and review it.